**Step 4 of a prompt eval: the grader**

A grader is the part of a prompt evaluation (eval) workflow that objectively measures the quality of Claude's responses. It comes in at step 4, "feed through a grader". Each question-answer pair, made of a sample question and the response that Claude gave to it, is fed into the grader. The grader then assigns that response a score based on answer quality, typically on a scale from 1 to 10.